The single agent loop kit from Anthropic keeps model ids and prices out of its code and docs, under a rule in its CLAUDE.md: "No model ids and no prices in code or docs." The model is taken from `KIT_MODEL`, and prices are passed as arguments to `compare.py`. A single exception exists. A record of a run, meaning an example's results and its write-up, names the public model id that the numbers came from.